Client-side prioritization is how the Model Context Protocol (MCP) Events extension (SEP-3415, created 2026-10-05) expects a busy agent to cope with incoming events. When several events arrive while the LLM is occupied, the client SDK can rank them by event type, severity or recency. The same approach handles head-of-line blocking, where an event that is slow to process delays the ones after it. The SDK can keep a queue per subscription and let the agent framework process events concurrently or by priority.